Designers and product managers, not only engineers, decide how Pendo's sub-agents work, because the definitions are written in plain language. Zain Lakhani, Pendo's Chief AI Officer, contrasted this with other frameworks the company had tried, "where you have to write a ton of code, construct your own graphs and nodes." He named this as one of the things that stood out when Pendo chose a platform for Novus, and the feature he credited was the sub-agent architecture in Claude Managed Agents.